**How to create and ship a local plugin in Claude Code (changes from May 28–29, 2026)**

Three changes in Claude Code 2.1.154 and 2.1.157 shortened the path from an idea to a working plugin.

**1. Scaffold it.** Version 2.1.157 (May 29, 2026) added a command that creates a new plugin in `.claude/skills`:

```bash
claude plugin init <name>
```

**2. Skip the marketplace.** A marketplace is a source from which plugins are installed. The same 2.1.157 release began loading plugins found in `.claude/skills` directories automatically, so a plugin scaffolded there needed no marketplace to be picked up.

**3. Decide whether it starts switched on.** Version 2.1.154 (May 28, 2026) let a plugin declare that it is off by default. The declaration could go in `plugin.json` or in a marketplace entry. In `plugin.json` the field looks like this, with the other fields omitted:

```json
{
  "defaultEnabled": false
}
```

A person who wants such a plugin turns it on with `/plugin` inside a session or with `claude plugin enable`. One exception applied: dependencies of enabled plugins were still enabled automatically. If an enabled plugin depends on yours, `defaultEnabled: false` does not keep yours off.

**4. Manage it with less typing.** Version 2.1.157 also added autocomplete for the arguments of `/plugin`. It completed three kinds of argument: subcommands, the names of installed plugins, and plugins from known marketplaces.

If a step does not behave as described, run `claude --version`. Steps 1, 2 and 4 arrived in 2.1.157, and step 3 arrived in 2.1.154.